Noel runs a small bakery and chats with Claude on the free claude.ai plan. He would like help fixing his ordering website directly from the terminal, and wonders whether his current login is enough for Claude Code.

It isn't. The free claude.ai plan comes without Claude Code access. Claude Code requires one of these account types: Pro, Max, Ultra, Team, Enterprise, or Console. Noel needs one of them before he can log in.

His sister, who works at a logistics firm, has another route. Claude Code also works with a third-party API provider such as Amazon Bedrock, Google Cloud's Agent Platform, or Microsoft Foundry, so her company can use it through one of those providers.